Claude Code is special for more than code understanding, according to the Claude Agent SDK cookbook README in anthropics/claude-cookbooks. The README lists five abilities: breaking complex tasks into manageable steps autonomously, using tools effectively and deciding which to use and when, maintaining context and memory across long-running tasks, recovering gracefully from errors and adapting approaches when needed, and knowing when to ask for clarification versus when to proceed with reasonable assumptions.